**Decision Guide: Choosing a Skill in Microsoft Ads Skills by PaidSync.ai**

The Claude marketplace plugin Microsoft Ads Skills by PaidSync.ai divides Microsoft Advertising (Bing Ads) work among separate skills. This guide matches four common situations to the skill that the plugin's listing describes for each.

**You need a new Search campaign and have only a short brief.** Use `microsoft-campaign-build`. From that brief it plans a complete Search campaign, setting out the conversion goal, the budget and bid strategy, locations and location intent, networks, and ad groups organized by theme.

**Your campaigns exist in Google Ads and you want them in Microsoft Advertising.** Choose `microsoft-google-import-check`, which both plans and checks the import. It covers what comes over under the options you select, namely goals, audiences, account negatives and URL settings, and it identifies the settings to recheck once the import is done.

**You suspect that money is going to traffic that does not pay off.** Turn to `microsoft-search-terms-waste`. This skill finds wasted spend in the account, including search terms that cost money and never convert, irrelevant themes grouped by word, and weak syndicated search partner sites.

**You doubt that conversions are being tracked properly.** Run `microsoft-uet-conversion-check`, the skill for Microsoft Advertising conversion tracking. It establishes whether the UET tag is installed and recording, then examines every conversion goal for its type, tracking status, count type, window and revenue setting.